**Q: How much credential work lands on me with each auth option in Anthropic's MCP tunnel Helm chart?**

With programmatic access, the recommended option, you don't handle secrets by hand. You create a Workload Identity Federation rule scoped to `workspace:manage_tunnels`. The chart's setup component then authenticates, fetches the tunnel token, generates a certificate authority (CA) and server certificate, registers the CA with Anthropic, and stores everything in a Kubernetes Secret.

On the manual path, those jobs are yours:

- Get the tunnel token from the Claude Console.
- Generate the CA and server certificate.
- Register the CA in the Console.
- Supply the credentials to the cluster as Secrets.

Both paths need access to MCP tunnels on Claude Platform, which are in research preview.